"Managing admins" covers a specific set of Admin API operations in a Claude Console organization: inviting an admin, giving a member the admin role, and changing or removing an admin. Only some credentials are allowed to perform them, and the scope on a token does not settle the question. An access token from a federation rule, for instance, can carry `org:admin` and still be unable to manage admins. A token obtained by an admin through `ant` CLI sign-in can, provided it is used from a listed address when IP allowlisting is on.